A fund accountant must work out how much each investor owes in fees, and the figure has to come out identical every time and stand up to review. He is unsure how AI fits a job with no room for variation. Anthropic's guide "The AI investment firm" says that some tasks are rule-based calculations with exactly one right answer, such as investor fees or whether a position breaches a risk limit. At leading firms these tasks run as deterministic code, so the same data always gets the same answer, and the logic can be tested and audited. Claude's part is to write that program and the tests that check it. The accountant would have Claude write the fee program and its tests, and the program would then do the calculation.